A 429 from Delete project asks the client to pause and try again. For a project in claude.ai's new projects experience, the Compliance API client waits at least `retry-after` seconds, repeats the call, and backs off if another 429 comes back. The exception is a response with the `x-should-retry: false` header, which should not be repeated at all. Some sessions may already be deleted when the 429 arrives. The endpoint is available to Claude Enterprise organizations only.